**Can I change who has access to a padlet through Claude, or is it just for commenting?**

You can do both with the Padlet connector for Claude. On the discussion side, it lets you comment on posts and moderate the conversation on a padlet, Padlet's term for a collaborative board. On the access side, it manages sharing settings, which means modifying permissions, passwords, collaborators, and email invitations. A teacher could, for instance, reply to a student's post, change the board's password, and invite a co-teacher by email within the same conversation.